Two scripts power a small brewery's tasting-notes writer. One calls the Claude API through the TypeScript SDK, and the other sends raw HTTP. On a freshly installed server where nobody has configured a credential, both break, but only the raw HTTP script logs a status code.

The difference lies in where each failure happens. The raw request reaches the Claude API carrying neither an `x-api-key` header nor an `Authorization` header, so the API answers 401 `authentication_error`. The TypeScript SDK, like the Python SDK, fails before sending anything when it has no credential, which means no 401 exists for the code to catch. A handler that watches only for a 401 misses this case in those two SDKs. For the SDK script, setting `ANTHROPIC_API_KEY`, or running `ant auth login` and leaving the client constructor empty, supplies the missing credential.